Every year a paralegal prepares the same kind of board authorization by copying last year's document and editing it by hand. She wants to know whether that sort of repeat work suits the tool her team has installed.

It is the intended use. The written-consent skill in the corporate-legal plugin (anthropics/claude-for-legal) is designed for day-to-day consents that have direct precedents in the user's consents repository or seed documents, meaning prior consents supplied as models. Its scope warning names officer appointments, equity grants, annual authorizations and standard contract approvals as the right use case.

For her annual authorization, the skill finds a prior consent that closely matches, adapts it to the current action and produces a clean draft. Major one-off actions are treated differently: the skill says outside counsel review is prudent for those whatever it produces.